No hand-written page handling is needed in Java to visit every member that the Claude Admin API lists for an organization. An enhanced for loop does it, provided that the list call ends in `.autoPager()`:

```java
for (var user : client.beta().organization().users().list(params).autoPager()) { /* ... */ }
```

The `params` variable comes from a builder, for example `UserListParams.builder().limit(10).build()`. Builders of this kind for the Admin API are found in the Java SDK under `com.anthropic.models.beta.organization.*`.